A bakery owner named Kwame has a flyer design open inside Claude through Canva. He wants the headline reworded but doesn't feel like hunting through the controls to do it himself.

Canva is one of Claude's interactive connectors, which display live apps within a conversation. To have Claude modify something, refine a result or navigate to a different context in the open connector, Kwame types the request in the conversation input, for example "Change the headline to mention the weekend sale." Claude can interpret the request and update the interface accordingly.

There is a limit: Claude can only take actions that the connector's developer has made available, so a change outside that set is not something Claude can carry out. Kwame approves these actions the same way he approves any connector's actions in Claude.